An organization that wants its connected repositories monitored by a hosted service should look at the managed Claude Security product, which is offered on the Enterprise plan. Two things carry this name. The plugin installs into Claude Code and scans a repository or diff in a session, a shell, or GitHub Actions, while the managed product is the hosted layer that does the monitoring.